**Getting a signal in the VS Code terminal**

Noor builds dashboards and keeps Claude Code in the VS Code integrated terminal. She glances at the panel every few minutes to see whether Claude needs her, because that terminal never shows a desktop alert.

A Notification hook fits her setup. It is an entry in Claude Code's settings that plays a sound or runs a custom command when Claude needs attention, and it works in any terminal. That makes it useful in terminals that receive no desktop notification, such as Warp or the VS Code integrated terminal. The other option for those terminals is setting `preferredNotifChannel` to `"terminal_bell"`.

She configures the hook under `hooks` > `Notification` in `~/.claude/settings.json`, with `"type": "command"` and the command to run. The hook runs alongside the built-in notification rather than replacing it, so adding one doesn't turn off the desktop notification Claude Code sends in Ghostty, Kitty, or iTerm2.